Kwame, a graduate student comparing reagents, keeps a text file with one line that he pastes at the top of every new Claude chat: a request that all answers come as tables. When he forgets, he usually gets prose.

Claude's Settings can replace the text file. A standing instruction is one saved in Settings so that Claude applies it in future chats, whereas a typed instruction stays in the chat where it was sent. Kwame goes to Settings and adds his table request there. To confirm that it works, he starts a new chat, turns memory off for that chat only (if memory is on) before sending anything, and asks a question. The answer should arrive as a table even with memory off. If a step confuses him, he can ask Claude for help.